# Troubleshooting: a Claude Code cloud scheduled task produced nothing

**Applies to:** cloud scheduled tasks (formerly routines) in Claude Code, which are in research preview.

**Symptom:** a task was due, but the expected work never appeared.

**First step:** question the run history from the CLI. On Claude Code v2.1.227 or later, ask something like `/schedule why did my nightly review do nothing this morning?`. You get a list of recent runs with statuses and web links, plus an explanation drawn from a run's log that covers tool errors, permission denials and the final result.

**Cause 1: the GitHub connection lapsed.** When the connection is missing or expired at the time a run is due, the task skips runs for up to 72 hours. Reconnecting inside that window is enough, and the task resumes by itself. Past 72 hours the task turns off, so reconnect GitHub and then switch the task back on yourself.

**Cause 2: the run is waiting for you.** Auto mode, in which a classifier model allows or blocks actions in place of your approval, doesn't remove every permission prompt. An action that matches an ask rule still prompts, and a prompt can also appear once blocks reach auto mode's repeated-block thresholds. Open the run from the task's detail page and answer it.

**Cause 3: a connector tool was left out.** Connectors are the claude.ai integrations on your account. If your organization set one of their tools to `ask`, the task can run without that tool instead of pausing for approval. When the task needs the tool, ask an Owner to remove the `ask` restriction.

**After the fix:** find the task with `/schedule list`, change it with `/schedule update` if necessary, and test it immediately with `/schedule run`.